`protected override async execute` is how a TypeScript subclass hooks into a beta browser toolset driver in the Anthropic SDK. It awaits `super.execute(ctx, name, input)` and finds the call ID at `ctx.toolUse?.id`. `MyBrowser` is your driver class.

```typescript
import type { BetaToolsetCallContext } from "@anthropic-ai/sdk/helpers/beta/toolsets";
import type {
  BetaBrowserMemberInput,
  BetaBrowserMemberName
} from "@anthropic-ai/sdk/resources/beta";

class LoggedBrowser extends MyBrowser {
  protected override async execute(
    ctx: BetaToolsetCallContext,
    name: BetaBrowserMemberName,
    input: BetaBrowserMemberInput
  ) {
    const result = await super.execute(ctx, name, input);
    console.log(ctx.toolUse?.id ?? "-", name);
    return result;
  }
}
```

The SDK now treats every member (browser operation) as implemented, so turn off unserved ones with `configs`.